**A config file with a password in it**

Consider Claude requesting `cat` on a configuration file through the bash tool (`bash_20250124` on the Claude API), where the file happens to contain a database password. Your application runs the command, and whatever it places in the `tool_result` reaches Claude in the next request. Running the session in a container does not alter that text. The application should strip the password, along with any other credentials or secrets, from the output before sending it. This security control is redaction.